**I'm designing one table for plugin updates, billing top-up changes, owner transfers and project events from the Compliance API. Which columns do they have in common?**

The plugin update, prepaid auto-recharge, usage credit auto-reload, primary owner transfer and Claude project activities from the Claude Compliance API's `GET /v1/compliance/activities` share these fields:

- `actor`: an `APIActor`, `UserActor`, `UnauthenticatedUserActor` or one of 9 more actor types.
- `type`: optional, defaulting to the activity's own name, such as `primary_owner_transferred`.
- `id` and `created_at`: optional strings.
- `organization_id` and `organization_uuid`: optional strings that can also be null.

Of these, only `actor` isn't marked optional, so let the other columns be empty. Don't assume the actor is always a `UserActor`. Fields such as `claude_project_id` or `new_owner_id` belong to particular types and need separate handling.